A release engineer notices that his company's rules for AI agents are checked at scheduled reviews, while agent deployments go out between them. He wants the rules checked whenever something ships.

Continuous policy enforcement with automated compliance checking is the name that Anthropic's "Zero Trust for AI agents" guide gives this. It is the AI governance capability at the Advanced tier, which the guide describes as aspirational for most organizations and a baseline for those with high-risk deployments or stringent regulatory requirements.

Five practices make up the capability:

- Integrate policy checks into deployment pipelines.
- Implement automated detection of policy violations.
- Establish metrics for policy compliance and effectiveness.
- Maintain audit trails of governance decisions.
- Update policies based on incident learnings.

The first item speaks directly to the engineer's problem, since the check becomes part of the pipeline that deploys each agent.